# Design note: when a downloaded Claude Desktop update installs

With auto-updates enabled, Claude Desktop has several points at which a downloaded update can take effect.

The earliest is the usual one. After 10 minutes with no window in use and no task running, the update typically installs, ahead of any deadline.

A Claude window in front can hold the update back on an idle device. The key `autoUpdaterIdleRestartHours` ("Auto-update hold while Claude is in front", integer 1–72, since version 18.57950.0) bounds that hold, counted in hours after download: 1 restarts once the device is idle, and 8 restarts after roughly 7 hours. Without a value, the hold continues until the force-install. Idle here means 10 minutes without input, which includes someone reading or presenting. Users get a notification one minute ahead, and input, device tasks or unsaved work push the restart back.

The outer bound is `autoUpdaterEnforcementHours` ("Auto-update enforcement window", integer 1–72, since version 1.2581.0). Left blank, it restarts the app after 72 hours once the device is idle for 10 minutes, and on macOS it also waits up to 72 hours while the keychain is locked. Given any number, 72 included, it restarts on time even with an active user. An `autoUpdaterIdleRestartHours` value larger than this bound has no effect.

Blank or set, the forced restart waits while Claude is mid-task on the device or the update server doesn't answer. On macOS outside third-party deployments, Claude closes instead of restarting if the keychain is still locked and the device is locked or idle.

```json
{
  "autoUpdaterEnforcementHours": 48,
  "autoUpdaterIdleRestartHours": 8
}
```